**Before I build a billing bot around mandatory tool calls: how do I write "must call something" versus "must call this one", and will it work on whichever Claude model I pick?**

Use the `tool_choice` parameter of the Claude Messages API. This value requires a call and leaves the choice of tool to Claude:

```json
{"type": "any"}
```

This one requires `send_email` and excludes every other tool, along with a plain reply:

```json
{"type": "tool", "name": "send_email"}
```

Model choice matters. Claude Fable 5.2 and 5.1, Claude Mythos 5.2 and 5.1, Claude Opus 5.6 and 5.5, and Claude Sonnet 5.6 and 5.5 return a 400 error for both types, whatever the thinking settings. Other models, such as Claude Opus 5, accept forcing, except with manual extended thinking (`thinking: {type: "enabled"}`), which returns an error.